`sidebar_color` is the hex color property that sets the optional sidebar of a `section` component in a Zoom Team Chat message card. The Zoom plugin's message card reference, in Anthropic's knowledge-work-plugins repository, lists four common values for it: `#10b981` (green) for success, `#ef4444` (red) for error, `#f59e0b` (orange) for warning and `#3b82f6` (blue) for info.

```javascript
{
  "type": "section",
  "sidebar_color": "#10b981",
  "sections": [
    { "type": "message", "text": "✅ Build completed successfully" }
  ]
}
```